A plugin or other command can share its name with Claude Code's built-in pull request commands, `/ship` and `/steward`. Typing the short name a second time runs the built-in version. The other command needs its full name, for example `/my-plugin:ship`, which the `/` menu and the message both show. Claude Code reports this clash with a message that opens `Nothing started. /ship is a command built into Claude Code`, with matching wording for `/steward`.